The owner of a plumbing company suspects his Bing ads are showing for searches that have nothing to do with plumbing, and he wants to see which search terms people typed and add negatives for the irrelevant ones. Inside the Microsoft Ads by Markifact plugin from the Claude marketplace, the component for this is `microsoft-ads`. It is built for working with Microsoft Advertising (Bing Ads) through Markifact. Its described uses include search terms and negatives, which match his problem directly. The same component also covers Microsoft Ads reports, account audits, keyword research, Google Ads imports and recommendations. He could use it to review his search terms, then request an account audit or keyword research for his services.